An eval health audit for a Claude API evaluation suite has five groups of checks, each tied to one question:

- **Task design:** are the cases right?
- **Harness design:** is the scaffolding right?
- **Metrics hygiene:** are cost and latency measured correctly?
- **Grader design:** is the scoring right?
- **Detecting the change being sought:** is there enough signal for the decision?

Together these groups establish whether the eval can be trusted to compare models, prompts or configurations.